Some teams want Claude Code to treat its sandbox, which isolates the shell commands Claude runs, as mandatory. Under that policy an engineer's machine with an unsupported platform or a missing sandbox dependency can't start Claude Code at all. Should the sandbox break after startup, each sandboxed command is refused, and a command that failed within the sandbox gets no second try outside it. An administrator obtains this behavior by pairing two values in managed settings: `sandbox.failIfUnavailable` as `true` and `sandbox.allowUnsandboxedCommands` as `false`.